**Deduplicating or hash-matching artifacts without downloading them all**

A data loss prevention (DLP) tool that wants to spot duplicate artifacts, or compare them with a set of hashes, does not have to pull down the text of each one from the Claude API. The metadata response already carries a hash and a byte count, each calculated from the UTF-8 encoded artifact text. Those values are the `md5` and `size_bytes` fields returned by the compliance endpoint `GET /v1/compliance/apps/artifacts/{artifact_version_id}`.